After Claude's threshold compaction beta summarizes a threaded conversation, the way forward is a new thread built from that summary. Two constraints block the alternatives. The response that delivers the summary in a `compaction` block is never stored, so it cannot be appended for a continuation. Existing turns cannot be replaced either, because a message thread in the Messages API only accepts additions.